Before a Claude Code agent at Garner Health starts implementing a task, it puts its own assumptions under pressure. This check is a set step in the company's development lifecycle, which runs as a plugin of standardized skills. Garner's platform engineering manager, Evan Magnussen, calls the step "antagonistic research," as Anthropic reported in an August 7, 2026 article about how teams run Claude Code's auto mode in production.